**Q: I build our internal cost dashboard in Java. Can I filter usage and cost reports down to Claude Meetings or Claude Science, and which version do I need?**

Both are available in the product filter, from different releases of the Anthropic Java SDK. Version 3.22.0 (2026-12-14) added Claude Meetings to the product filter of the usage and cost reports, and version 3.25.0 (2026-12-18) added Claude Science. To filter on both, use 3.25.0 or later.

Version 3.22.0 brought two tag-related additions that may matter for a dashboard too: chat and session tags in the usage and cost reports, and `allow_on_chats_and_sessions` on Project tag keys.